**I figured I could request plain `phone:read:call_log` to call Zoom Phone's Get call log details endpoint. Is that right?**

No. The granular scopes reference in the Zoom plugin (a partner-built plugin in anthropics/knowledge-work-plugins) lists no unsuffixed `phone:read:call_log` scope for that endpoint. It gives two options, each ending in a suffix:

- `phone:read:call_log:admin`
- `phone:read:call_log:master`

Those same two OAuth scopes are listed for three other Zoom Phone endpoints: Get call history, Get call history detail and Get call element. According to the reference, all four endpoints use one of the suffixed forms, and none of them shows the bare `phone:read:call_log` version.